A misconfigured retention setting fails silently: Claude returns no error when a workspace has the wrong one. After you separate customers who qualify for zero data retention (ZDR) from those who don't, ask an organization admin to look at both workspaces, choosing each from the top dropdown menu if the page offers one. Ineligible customers' workspace needs standard (30-day) retention, while eligible customers' workspace must be without it. The place to look is the Data retention page of the Claude Console (platform.claude.com/data-controls/retention).